An online ticket marketplace wants its CI job to manage organization webhooks through Terraform. The job authenticates with a federation token whose only OAuth scope is `org:admin`, and its federation rule points at a workspace for internal tools.

That workspace matters in the Anthropic Terraform provider. A login holding only `org:admin` has no tie to a workspace. A federation token with that single scope does have one, although the provider block's `workspace_id` can't pin it. To manage organization webhooks, such a token must be tied to the organization's default workspace.

A federation token gets its workspace from its rule. When the rule covers all workspaces or more than one, the profile file's own `workspace_id` setting supplies it. The team therefore uses a rule for the default workspace, or names the default workspace in the profile file under a rule that covers it among others.